If users in a Claude for Government organization cannot use Claude, an owner can see what is blocking them, and where each item gets resolved, on the Readiness page of the organization admin portal. An owner with a new organization whose setup is not yet complete finishes that work in the same portal with the Setup wizard.